Two administrators might each attach Support tools, a Claude Tag Bundle (a named set of access for Claude), to the same Slack workspace. The second request, made through the beta Claude Tag API that only Claude Enterprise organizations can use, receives the attachment that is already in place. Repeating an attachment to the same channel works the same way. What comes back in both cases is the existing Bundle target, the API's name for an attachment.